Artificial intelligence and large language models form what Anthropic calls a "unique context" for questions of privacy. The company considers privacy laws and regulations from around the world, as well as the needs of its customers, with that context in view. Assessing law and customer needs in the setting of AI and large language models is one element of Anthropic's holistic approach to data privacy and security, which is how it describes its stance on GDPR and related issues.